Hiroshi is writing unit tests for a tool that summarizes access to his manufacturing company's Claude projects. He needs a realistic stand-in for the server's reply so the tests can run offline.

A successful (200) response from the Claude Compliance API's List project collaborators endpoint, `GET /v1/compliance/apps/projects/{project_id}/collaborators`, looks like this:

```json
{
  "data": [
    {
      "granted_at": "2019-12-27T18:11:19.117Z",
      "role": "admin",
      "type": "user",
      "user_id": "user_id"
    }
  ],
  "has_more": true,
  "next_page": "next_page"
}
```

The top level has three fields. `data` is the array of collaborators, here a single individual user holding the `"admin"` role. `has_more` says whether further records exist, and `next_page` is the token to send as `page` in the next request. This sample shows only a `"user"` entry, so Hiroshi should also add test cases for the `"group"`, `"organization"` and `"organization_role"` types.